**Code review: is this rename in my migration PR right?**

*We strip the key header so our Go service sends only its auth token. For Claude API version `2026-10-21` I changed this:*

```go
option.WithHeaderDel("X-Api-Key") // now: option.WithHeaderDel("Authorization")
```

Delete the line instead of renaming the header. Your token travels in `Authorization`, so the new version would remove the very credential you want to send. The same advice covers equivalent code in the Python, TypeScript, PHP and Ruby SDKs.

A client now holds one credential, so what remains is making sure that it's the token. Watch the environment: if you pass nothing in code and both `ANTHROPIC_API_KEY` and `ANTHROPIC_AUTH_TOKEN` are set, the client uses the key.